H.264 NAL units or JPG/PNG frames are what a Zoom RTMS app receives as video through the `@zoom/rtms` SDK, and the handler for them takes four arguments: `(buffer, timestamp, trackId, metadata)`. That callback is `client.onVideoData`. According to the Zoom plugin's SDK Quickstart, audio and screen share use three arguments with no `trackId`, `(buffer, timestamp, metadata)`, through `client.onAudioData` and `client.onShareData` respectively.

```javascript
client.onVideoData((buffer, timestamp, trackId, metadata) => {
  console.log(`Video from ${metadata.userName}: ${buffer.length} bytes`);
  // H.264 NAL units or JPG/PNG frames
});
```